# Decision guide: choosing a retrieval notebook in the LlamaIndex folder of the Claude Cookbooks

Four notebooks in the `third_party/LlamaIndex` folder of `anthropics/claude-cookbooks` address how an application answers user queries from documents or indices. RAG below means retrieval-augmented generation. The questions that follow match a need to a notebook.

**Is the goal simply a RAG pipeline built with LlamaIndex?**
Open `Basic_RAG_With_LlamaIndex.ipynb`. Building RAG pipelines with LlamaIndex is the subject of that notebook.

**Does the application have several indices, with each user query needing to reach the appropriate one?**
Use `Router_Query_Engine.ipynb`. It shows how LlamaIndex's `RouterQueryEngine` routes user queries to different indices.

**Are the user's queries complex, and do they span multiple documents?**
The matching notebook is `SubQuestion_Query_Engine`. It demonstrates LlamaIndex's `SubQuestionQueryEngine`, which it uses to answer complex queries of this kind.

**Is the number of documents large?**
Turn to `Multi_Document_Agents.ipynb`, which helps developers build an efficient RAG pipeline for a large number of documents.

The last two cases both involve more than one document, so they are easy to confuse. `SubQuestion_Query_Engine` is described by the kind of query that it handles: a complex one spanning multiple documents. `Multi_Document_Agents.ipynb` is described by the size of the collection and by the efficiency of the pipeline. `Router_Query_Engine.ipynb` differs from both, because its stated subject is sending queries to different indices.